**I'm writing retry logic for our Admin API client. Is a 409 from organization webhooks always safe to just retry?**

One of its two causes calls for a retry, and the other calls for a different request. The organization webhooks beta on the Claude API returns a `409` in these cases:

- **Concurrent change:** another request modified your organization's endpoints at the same moment. Send your request again.
- **Shared URL:** the request would leave two enabled organization webhook endpoints with the same URL. Repeating it unchanged hits the same conflict.

To clear the URL conflict, choose another `url`, or first delete the other endpoint or update it with `"state": "disabled"`. Put a cap on retries, so that a shared-URL conflict surfaces as an error and doesn't loop.